Working in a throwaway prototype, Viktor started Claude Code with `--dangerously-skip-permissions`. He then asked for two helper sessions and wrote in his request that the database one should begin in a stricter mode. It didn't.

Claude Code's agent teams, in which a lead session spawns teammate sessions, don't allow per-teammate permission modes at spawn time. A new teammate starts with the lead's mode, and that includes `bypassPermissions`, the mode that `--dangerously-skip-permissions` turns on. Both of Viktor's teammates therefore began in `bypassPermissions`. One exception is a lead in `dontAsk` mode, whose teammates start in Manual mode; for a split-pane teammate of a Manual or `dontAsk` lead, that needs v2.1.317 or later.

Viktor should choose the lead's mode with its teammates in mind before spawning them. Agent teams are experimental and require `CLAUDE_CODE_EXPERIMENTAL_AGENT_TEAMS=1`.